A person who wants Claude to answer money questions from their own financial information can add a connector built for that purpose. Its tagline reads "Understand your finances on your own terms," and its listing tells users to "Ask Claude about your own financial life and get answers grounded in your real data." The connector is called Belvo MCP, and its page in the Claude marketplace is claude.com/marketplace/plugins/belvo.